An agent, session or file created through the Claude API is suddenly nowhere to be found. A workspace mismatch is the usual explanation: the token now in use is scoped to one workspace, while the resource was created in another. Interactive-login tokens from the Anthropic CLI (`ant`) are bound to at most one workspace, and resources outside it are not shown. To see which workspace is currently active, run `ant auth status`.